An amateur football league builds fixture lists with an agent. One part of the service executes pitch-availability lookups while another follows the conversation, and the developer wants both to end together, whether the job succeeds or throws.

For Claude Managed Agents in TypeScript, tie the session tool runner to the event loop like this:

```typescript
const runner = client.beta.sessions.events.toolRunner(session.id, { tools: [checkPitch], maxIdleMs: 0 });
async function runTools() {
  for await (const call of runner) if (call.isError) console.error(`${call.name} failed`);
}
const stop = new AbortController();
try {
  await Promise.all([runTools(), followSession(stop.signal).finally(() => runner.abort())]);
} finally {
  stop.abort();
}
```

`checkPitch` is built with `betaZodTool`. `followSession` is the developer's own streaming loop, and it passes the signal to its requests so that `stop.abort()` cancels them. The runner is aborted as soon as `followSession` returns, so that function must keep reconnecting until the turn is truly over. An older runner can run a denied call; use the latest SDK.